**How Claude Sonnet 4.5 and Claude Haiku 4.5 track their remaining context**

The context window is all the text a Claude model can reference while generating a response, including the response itself. Two models, Claude Sonnet 4.5 and Claude Haiku 4.5, have a feature called context awareness: they are told how much of that window remains, so they can plan a long task against real numbers. No other model receives this information through these tags.

The mechanism has two parts, and the Claude API handles both. First, the system prompt of every request receives the total size of the window:

```xml
<budget:token_budget>200000</budget:token_budget>
```

The value 200000 corresponds to the 200k-token context window that both models offer.

Second, whenever a tool call finishes, the API reports what has been consumed and what is left:

```xml
<system_warning>Token usage: 35000/200000; 165000 remaining</system_warning>
```

In this example, 35,000 tokens are in use and 165,000 are still free. Developers have nothing to enable and never write either tag into a request, because the API injects them.

These figures are not limited to text. Tokens from images are part of the budgets too, so a conversation containing images shows that consumption in the reported numbers.

The tags describe the context window of the current request. An agent whose work stretches over several sessions needs something more: state artifacts designed so that a new session can recover context quickly. The multisession pattern of the memory tool gives a concrete way to build this. Claude Sonnet 4.5 is retired on Anthropic-operated platforms, while partner-operated platforms follow their own retirement schedules.